Failed, pending and large transactions are called out as unusual in a Business Pulse report, each with its amount and counterparty. A week without any gets the sentence "No unusual transactions this week." in their place. The same part of the report compares the last seven days of settlements with the seven days before, and gives totals for PayPal and Square unless those are not connected. Anthropic's Small Business plugin titles this part Revenue & Sales in the output template of its business-pulse skill.